Dynamic workflows shift authorship to the agent: in Claude Managed Agents, the agent writes the workflow that its background run of many agents follows, phase by phase. This shapes how a run is tuned. Whether the aim is lower cost, higher speed or better results, the first step is the same, which is to read the workflow the agent wrote. Changes come only after that reading.